**Is threshold compaction GA yet? And is it Claude API only? We run on a cloud provider.**

It's still in beta, and it isn't limited to the Claude API. Threshold compaction, which automatically summarizes older context at a token threshold, uses the beta header `compact-2026-01-12`. It is offered in beta on each of these platforms:

* Claude API
* Amazon Bedrock, including bedrock-runtime
* Claude Platform on AWS
* Claude Models on Google Cloud, both Anthropic managed and Google managed
* Microsoft Foundry

Note that the header name differs in format from the strategy name. The header is `compact-2026-01-12`, while the Messages API edit type that enables the feature is `compact_20260112`.